**Shouldn't a user's groups just be in the Entra token? My Claude Desktop bootstrap server sees no `groups` or `roles`.**

They aren't there by default. Microsoft Entra ID leaves both `groups` and `roles` out of access tokens unless you turn them on, although the `oid` claim is always present. For a bootstrap server, the endpoint that authorizes each Claude Desktop user and returns their configuration, you have two options. Enable the groups claim under App registration → **Token configuration**, or define **App roles** and assign users through **Enterprise applications**.

On Okta the setup differs: create a custom authorization server with an audience that your bootstrap server validates, then add a `groups` claim with a group filter to that authorization server.